**MCP resource versus MCP prompt**

MCP resources and MCP prompts are both things a person gives Claude, so a developer can be torn between them. A resource is data such as a document, and a prompt is a saved message. The deciding question is whether the text is the whole message. If it is, make it a prompt, like a team's weekly room booking request. If it goes along with a message the person writes, make it a resource, like an event agenda.